# Provider restrictions in Claude Code managed settings

Claude Code can authenticate in many ways. It supports claude.ai credentials, Claude API credentials, Microsoft Foundry Auth, Bedrock Auth, Vertex Auth, Anthropic profile and Workload Identity Federation credentials, and Claude apps gateway session tokens. An administrator who wants a narrower range has two questions to settle: which account a session uses, and which service carries its requests.

Managed settings, the policy an organization deploys to developers' machines, answer these with separate keys. `forceLoginMethod` and `forceLoginOrgUUID` govern the account a session uses when it talks to Anthropic. `allowedProviders`, which requires Claude Code v2.1.285 or later, complements them by listing the services a managed machine may reach Claude through, such as the Anthropic API, Amazon Bedrock, or an LLM gateway.

The three keys can sit together in `managed-settings.json`:

```json
{
  "forceLoginMethod": "claudeai",
  "forceLoginOrgUUID": ["xxxxxxxx-xxxx-xxxx-xxxx-xxxxxxxxxxxx"],
  "allowedProviders": ["anthropic", "bedrock"]
}
```

Under this policy, two kinds of developer start normally: one signed in to the organization's claude.ai organization, and one configured for Amazon Bedrock. The refusal comes at two moments. A session set up for any other provider is refused at startup, and a session already running that switches to such a provider is refused on its next request.

Where the list lives determines how far it reaches. On managed machines it belongs in the managed source that carries the rest of the policy. If it is set only in server-managed settings, which an organization distributes from claude.ai, it applies only to sessions that fetch the organization's settings. Such a list is a convenience for machines that device management can't reach, and it is not enforcement.